**Computer use without an input schema: what the application has to build**

Most tools on the Claude API come with an input schema that the developer writes. The computer use tool is different. It is schema-less: the schema is built into Claude's model, the developer supplies none, and it cannot be modified. Declaring the toolset takes one entry in `tools`:

```json
{ "type": "computer_toolset_20260801" }
```

That entry gives Claude 17 member tools, individual actions such as `screenshot`, `left_click`, `type` and `zoom`. It is a client toolset, so the application runs every call in an environment it controls. The developer's effort therefore goes into execution rather than definition, and an application that handles the calls itself has four things to build.

1. **A computing environment.** Claude needs a display to interact with. Either create a virtual display or connect to one that already exists. Xvfb (X Virtual Framebuffer) or a similar technology is the typical choice.
2. **Action handlers.** These are functions that carry out each type of action Claude might request.
3. **Tool call processing.** This code extracts the calls from Claude's response, runs them and produces a result for each.
4. **The agent loop.** The loop wraps steps 2 and 3. It runs the requested calls through the handlers, returns the results to Claude and goes around again. It ends when a response contains no member tool calls.

The Python and TypeScript SDKs also have a computer toolset class for `computer_toolset_20260801`, in beta. The four steps above describe the route in which your own code handles the tool calls.